You can leave Claude a comment in the browser and get an answer without returning to the terminal to ask for one. From Claude Code v2.1.228, a comment you send to Claude on an artifact (a page your session published to claude.ai) is delivered to that session immediately. Whether the reply goes out unprompted depends on your permission mode, because some modes make Claude wait. The delivery works because Claude Code begins watching an artifact for comments once the session has published it.